**Q: Quick check before I set up the commerce-agents shopping agent on the Claude Agent SDK: the CLI comes with the install, and if Claude Code is already logged in I can skip the API key?**

Yes on both points. Running `scripts/install.sh` in the `anthropics/commerce-agents` repository installs `shopping_agent_sdk` with its dependencies, and the `claude-agent-sdk` package bundles the CLI that it starts. For credentials you have two options: set `ANTHROPIC_API_KEY`, or rely on a Claude Code installation that is already authenticated. To run on another platform, note that platform selection comes from the CLI's environment; the repository's `docs/deployment.md` describes it.